On `@anthropic-ai/sdk` releases older than 0.121.0, the Claude beta tool runner for TypeScript executes a turn's tools even when the turn ended badly. The bad endings are a tool call cut off by the token limit, a refusal, and output that never matched the schema. Each shows up in `stop_reason`, as `max_tokens` (with a `tool_use` block present), `refusal` and `schema_enforcement_failed`. When streaming, read that field after each `finalMessage()` call and leave the loop.

```typescript
for await (const messageStream of runner) {
  const message = await messageStream.finalMessage();
  if (message.stop_reason === "refusal") break;
  // also stop on max_tokens with tool_use, and schema_enforcement_failed
}
```